Reading a raw response as JSON or iterating over its body meant going through `response.http_response` in 0.x of the Anthropic Python SDK. That detour is unnecessary in v1. Metadata access carries over untouched (`.headers`, `.status_code`, `.url`, `.request_id`, `.retries_taken`, `.http_response`, `.elapsed`), and the `APIResponse` and `AsyncAPIResponse` objects from `.with_raw_response` now carry their own `json()`, `iter_bytes()`, `iter_text()` and `iter_lines()`. On the async client, iteration is written `async for chunk in response.iter_bytes():`.

```python
# 0.x
response.http_response.json()

# v1, sync client
response.json()
```